**User IDs and `ackReaction` for a Claude Code Telegram bot**

Deciding who may reach a bot run by the Claude Code Telegram plugin comes down to numeric user IDs, which Telegram's @userinfobot can supply. One limit applies to the `ackReaction` setting: any emoji outside Telegram's fixed whitelist is not accepted. For the `access.json` schema, skill commands, delivery config, mention detection, groups and DM policies, the place to look is the plugin's ACCESS.md file.